**Starting a Claude Code teammate under the lead's live deny rules**

A teammate that runs in-process follows the lead's live deny rules, whereas a split-pane teammate receives the lead's command-line deny rules on its own command line. That makes in-process the workaround when Claude Code declines to start a split-pane agent team teammate because a deny rule `cannot be handed to a teammate intact`. Open `/config` from the lead session, choose `in-process` for **Teammate mode**, and have Claude start the teammate once more. A row marked `overridden` that displays `in-process` already needs extra handling: step through the other values and land back on `in-process`.